Assessing an executive's track record and capabilities takes detail, and each bio in Claude's company research is expected to supply enough of it. Current role, prior experience, key accomplishments and education are mandatory, within 300-400 words per person, for 3-4 key executives. Coverage of insider ownership, the board's composition and governance, and a track record assessment sits beside the bios. All of this forms the Management Team section that Task 1 of the initiating-coverage skill specifies in Anthropic's financial-services GitHub repository.